**Handling a list or an error from web search**

Code that reads web search output from the beta Claude Messages API (`POST /v1/messages`) cannot assume it will always receive a list. The same `content` field holds an array of `web_search_result` blocks in one case and a lone `web_search_tool_result_error` object in the other, so a parser should check which shape arrived before looping over it. The response block that wraps this field is `web_search_tool_result`, and next to `content` it carries `tool_use_id`, a string, and `caller`, which is optional.